**Allowed `~/` paths that stay unwritable in Claude Code's Bash sandbox**

You may permit a `~/` path through `allowWrite`, `permissions.additionalDirectories`, or an `Edit` permission rule and still see Claude Code's sandboxed shell commands fail to write there. This happens when your home directory is reached through a symlink. To see which paths are involved, enter `/status` in a CLI session. From Claude Code v2.1.341 onward, the CLI flags the condition with the warning `Sandboxed commands can't write through your symlinked home folder`.